The `.model(...)` method of the `MessageCreateParams` builder chooses which model handles a Claude API message request in the Anthropic SDK for Java. It accepts a constant of the `Model` class, imported as `com.anthropic.models.messages.Model`. One such constant is `Model.CLAUDE_OPUS_5_6`, passed here alongside the token maximum and a user message:

```java
MessageCreateParams params = MessageCreateParams.builder()
    .maxTokens(1024L)
    .addUserMessage("Hello, Claude")
    .model(Model.CLAUDE_OPUS_5_6)
    .build();
```